**Q: Users of our coding assistant complain that watching Claude Opus 4.6 type out long answers takes a while. Was there ever an official option for quicker output on that model?**

There was: fast mode. Anthropic released it on February 7, 2026 for Claude Opus 4.6, and it provided significantly faster output token generation through the `speed` parameter. The stated gain was up to 2.5x as fast, which is a ceiling and not a fixed rate.

Three limits applied at launch. Fast mode was a research preview, it carried premium pricing, and access went through a waitlist, so it was not open to every account on release day.